A C# application that reaches Claude somewhere other than the Claude API or Claude Models on Google Cloud (Anthropic managed) configures refusal fallback on its client. The reason is that neither the array form nor the `"default"` form of the server-side beta is documented outside those two platforms. The Anthropic C# SDK's alternative is `BetaRefusalFallbackHandler`, assigned to the `Handlers` property of the platform's own client:

```csharp
Handlers = [new BetaRefusalFallbackHandler { Fallbacks = [new("claude-opus-4-8")] }]
```